**Bash tool platform availability**

The bash tool, which lets Claude request shell commands that the developer's application runs, has stable status on each of these platforms:

- Claude API
- Amazon Bedrock
- Amazon Bedrock (bedrock-runtime)
- Claude Platform on AWS
- Claude Models on Google Cloud (Anthropic managed)
- Claude Models on Google Cloud (Google managed)
- Microsoft Foundry

The tool's current version is `bash_20250124`, which requires no beta header.